Marcus, a support lead at a logistics startup, has been copying chat messages, tickets and deploy lists into one long document so an AI model can summarize an outage. The pasting takes longer than the summary.

In Claude Cowork he can add a connector, a link that lets Claude work directly with a tool, for each system the incident postmortem needs:

- **Slack:** Claude reads the war-room channel from start to finish and collects every status update, decision and timestamp.
- **Zendesk:** added as a custom connector, it supplies every ticket opened during the impact window, in the customer's own words.
- **GitHub (optional):** Claude lists the deploys and merged changes from the 24 hours before the incident began.

Marcus stays in control of the permissions and access that Claude has to these tools.